Picture a service on Claude Platform on AWS that lists the models, inspects one, counts tokens and then sends a message. Its first call, `GET /v1/models`, needs the IAM action `ListModels`, and its second, `GET /v1/models/{id}`, needs `GetModel`. Token counting at `POST /v1/messages/count_tokens` is authorized by `CountTokens`, even though the path begins with `/v1/messages`. The final request, `POST /v1/messages`, is the one authorized by `CreateInference`.